**An HTTP 400 from a file metadata request**

When a request for a file's metadata in the Claude API fails with HTTP status 400, the response may carry one of four named codes. These are `organization_on_hold`, `cmek_key_network_blocked`, `cmek_key_disabled` and `claude_code_key_creator_not_member`. Error handling should also allow for the general HTTP errors that any method can return. The four codes are listed for `GET /v1/files/{file_id}`, the Get File Metadata endpoint.